A developer of a chemistry tutoring app runs each test question three times against the old prompt and three times against a new one. Her script pools all the runs of each prompt into one average and subtracts, and she wants her numbers to match what a hillclimb eval report expects.

The hillclimb state schema (v2) defines `PairedDelta`, a paired comparison that works case by case. Take each case present in both variants. Average the variant's reps (its repeated runs of that case), average the reference's reps, and subtract the second from the first. Then compute a confidence interval over the resulting per-case deltas.

If a titration question scores 1, 1, 1 under the new prompt and 1, 0, 0.5 under the reference, its delta is 1 minus 0.5, or 0.5. The average of all such deltas goes in `mean`, and the interval bounds go in `ci_lo` and `ci_hi`.